The claude-md-improver skill, in Anthropic's CLAUDE.md Management plugin, advises documenting package relationships in a project's CLAUDE.md file. Its update guidelines describe this as "Architecture knowledge that isn't obvious from code" and offer a sample entry covering initialization order and import order:

```markdown
## Dependencies

The `auth` module depends on `crypto` being initialized first.
Import order matters in `src/bootstrap.ts`.
```

The module and file names are illustrative; a real entry would name the project's own dependencies.